EFS stands for Enterprise Frontier Safeguards, an Anthropic offering that is in beta. Under EFS, stored Claude prompts and responses are kept in the organization's own cloud account. Availability falls under the agreement the organization has with Anthropic. Examples of such terms are the Internal use only terms, the Commercial Terms of Service, and the Service Specific Terms.